No review step stands between a skill committed to a repository and an agent that loads it. In the Claude Managed Agents beta, a session that mounts a GitHub repository picks up the skills in its root `.claude/skills` directory at startup, and those skills act as instructions to the agent. Two habits follow from this. Choose only trusted repositories for mounting, and inspect `.claude/skills` first whenever outsiders can contribute. The underlying idea is that a mounted repository falls within the agent's trust boundary.